"Where do I switch off the old key?" asks a developer at a ski-rental company. She has rolled out a fresh credential for the link between Claude and the equipment inventory, and she wants the previous one to stop working.

For an MCP tunnel in Claude Enterprise, that step belongs to an Owner, meaning someone with the Owner or Primary Owner role. The Owner signs in to claude.ai, goes to **Organization settings > Tunnels** (https://claude.ai/admin-settings/tunnels) and opens the tunnel's page. Every connect token and every certificate authority (CA) there has a three-dot menu, and **Revoke** is inside it.

Timing matters. A tunnel can hold more than one connect token and CA, so the new credential should be deployed before the Owner revokes the old one. Since the developer's replacement is already in place, she asks an Owner to revoke the earlier token.